Saying "set us up," "carry on" or "use what you have" starts the setup of Claude for Manufacturing, but none of these phrases can approve a configuration draft that did not yet exist on screen. Claude is therefore told to stop after first displaying the complete Plant context draft and ask plainly for a yes. Only a subsequent turn, following an explicit yes with the draft visible, may write the memory block and render or publish the config page. The plugin's `onboarding` skill labels this requirement "two turns, never one."